Participant tiles in a Zoom Video SDK iOS app should be rendered from one kind of state and no other, according to the design guidance in the video-sdk skill of the partner-built Zoom plugin for Claude. The permitted kind is state that the SDK's delegate callbacks have updated. In the plugin's recommended architecture, those callbacks go from the SDK into the Session Store / Coordinator, the layer the UI talks to. The guidance's term for this is delegate-driven state.